New fraud detectors and judgment checks do not enter the anthropics/healthcare fraud-detection skill on their own. Even a candidate that has passed all five scrutiny gates is only a proposal, because no part of the output is committed automatically, and reviewing and merging it falls to a human. Anthropic's skill sets this rule for its propose-detectors process in PROPOSE-DETECTORS.md.